Workspace policy is the organization-level control for Anthropic Human Review on Claude Platform. Anthropic Human Review is the examination of automated safety monitoring results by a small, specialized Anthropic team, and the policy enforces the organization's settings for it across new workspaces. The place to set the policy is the organization's Data retention page, found at platform.claude.com/data-controls/retention.